Mapping a Security posture activity from the Compliance API Activity Feed into event columns starts with what each `data` element provides. Identity and timing come from `id`, `type` and `created_at`. The organization appears as both `organization_id` and `organization_uuid`. The change to the attestation is described by `control`, `action` and `status`. In the example activity, the person who attested is described by `email_address`, `user_id`, `ip_address` and `user_agent`. Those four sit in the nested `actor` object, whose `type` is `user_actor`.